Reading a file and running a file affect Claude's context differently in an Agent Skill, a directory of packaged expertise on Claude Platform. If Claude reads a bundled database schema, the schema's contents load into the context window. If Claude executes a bundled script with bash, the output is the only part that arrives. A file that is neither read nor run costs no tokens. These rules describe Level 3+ resources, the bundled files that load as needed.